`modernize-harden` is the code-modernization plugin command that comes after `modernize-transform` when a phase of the modernization is done:

```
/code-modernization:modernize-harden $system
```

It is one of two possible next steps once a module has been rewritten. The other applies while the phase still has modules left: the next step is then the next module in the modernization brief, `analysis/$system/MODERNIZATION_BRIEF.md`, which sets out the phases and their modules.